For a complete picture of what someone is paid, base salary alone is not enough: equity, bonus and benefits should be counted too, which gives total compensation. This guidance to work from total comp is the second of three tips for users in the `/comp-analysis` skill, which Anthropic publishes as part of its HR plugin for people operations.